An online furniture store prototyped its product-description writer against the Claude API using the string `claude-opus-5-5`. The company hosts its backend with Amazon, and the developer porting the job to Amazon Bedrock is about to paste the same string into the new setup.

That string needs to change, because Claude Opus 5.5 has different model IDs on Bedrock. There are two, depending on which Bedrock option the code uses:

- Amazon Bedrock: `anthropic.claude-opus-5-5`
- Amazon Bedrock (bedrock-runtime): `global.anthropic.claude-opus-5-5`

The first adds an `anthropic.` prefix to the Claude API name. The bedrock-runtime form adds `global.` in front of that. So the developer should confirm which of the two the port targets and set the matching ID. If the store chose Claude Platform on AWS instead, the ID for Claude Opus 5.5 would stay the unprefixed `claude-opus-5-5`.